Canceling a Claude Team plan subscription stops the next charge: the organization won't be billed for the following billing cycle. The effect is on the upcoming cycle, while the current one runs to its end with the team still able to use Claude. An Owner or Primary Owner performs the cancellation under Organization settings > Billing.